`pptx-author`, a skill in Anthropic's financial-services repository that builds PowerPoint decks in headless managed-agent sessions, lists "No external sends" among its conventions. The skill writes a file, and it never emails or uploads. The deck is saved to `./out/<name>.pptx`, and Claude is told to return the relative path in its final message so the orchestration layer can collect it.